**If I switch our connector's authentication type to test something and later switch it back, will the saved token or client ID still be there?**

Plan to enter them again. You change a Claude for Government connector by editing it on the **Connectors** card under **Settings > Config**. Changing the authentication method clears any stored secret, such as the value saved for **Header (shared secret)**. It also clears the app details saved for **OAuth (pre-registered app)**.

A saved header value appears only as `••••`, so have the original value available before you change the method. For a pre-registered app, keep the client ID ready, plus the tenant ID and scope for a single-tenant Microsoft Entra app.